Helper agents were available without limit in Anthropic's Claude Opus 5.5 team runs on the Claude API: a lead agent could start any number of them, on the same model, through a tool. It seldom did. Without the time-matters sentence and elapsed-time clock, a helper was started in 5 of 300 attempts on the DRACO research benchmark, 13 of 1,479 on Humanity's Last Exam and none of 280 on an internal physics set. The team figures mostly reflect the lead by itself, working with the team's instructions and tools.